Lucia, an infrastructure engineer at a media company, entered a short address that forwards to the real server handling her team's cloud model traffic. Claude Code requests don't arrive.

A cloud provider base URL in the Enterprise Admin Console, such as **Bedrock base URL** on the **Connection** page, must be the final address. Claude Code doesn't follow a redirect of a model request to another server, so Lucia replaces the short address with the real one.

Two more points affect her rollout. Each developer approves the address in a prompt before an interactive terminal session uses it, so she tells the team to expect that prompt. If a machine still doesn't use the connection, she looks at the Claude Code managed settings on that computer, because a cloud credential or custom request headers there can stop Claude Code from using it.